**Q: Last I heard, Claude artifacts max out at 20 MB of stored data. I'm planning a tracker with thousands of entries. Is that still the ceiling?**

The 20 MB figure applies to legacy artifacts, meaning those made in a chat before September 16, 2026. For the tracker you'd build now, the default limits are 100 MB of data and 25,000 documents, whichever the artifact reaches first. "Documents" here means saved records.

Both numbers matter when you plan. Many tiny records could hit the 25,000 count well before 100 MB, while large records could reach 100 MB first. Artifact storage is available on Pro, Max, Ultra, Team, and Enterprise plans, on Claude on the web and Claude Desktop.